**We're planning per-group Claude Code configs on our Enterprise plan, and a colleague told me that if I limit which models a group can use, that limit only covers local sessions. Did they get that right?**

Your colleague is correct. With group-based Claude Code settings, where an Enterprise Owner gives each group of members its own server-managed configuration, a group's model limits apply only in local sessions. Anthropic states this restriction alongside the feature's availability. When planning a group's configuration, treat any model limit you set for that group as covering local Claude Code sessions only, and do not count on it applying in sessions of any other kind.